Site crews ask a construction-scheduling bot questions in a team chat, and the bot, on Claude Fable 5.2, saves history per channel. When two threads in a channel are active, reasoning from one lands in the other's request and fails as `kind=unrelated` / `pattern=foreign_prefix`.

Under preserved thinking, the Claude API ties each `thinking` block to the conversation that produced it. This failure means a block came from another conversation. It is a session-keying bug, not an edit to earlier history, so hunting for a rewritten turn won't help. The fix is the key: store history per thread.

The same rule shapes a planned "continue in new thread" command. Reasoning cannot be carried into a new conversation. A branch keeps it only by replaying the history unchanged up to the fork; any other new thread starts from a summary.